# Testing at the wire in the Anthropic SDK for Python

The Anthropic SDK for Python, published as `anthropic` on PyPI and developed in the GitHub repository anthropics/anthropic-sdk-python, gives Python applications access to the Claude API. Its contributor guide, CLAUDE.md, describes how tests in the repository are written.

The first rule is that a test goes through the public API. It calls the SDK as a user would, while the HTTP layer underneath is mocked with `respx` or with an `httpx2.MockTransport` (the v1 line of the SDK is built on `httpx2`). The assertions are then made on the wire request, meaning the HTTP request that the SDK actually sends, and on its headers.

Two shortcuts are ruled out by the same guide: using `MagicMock` and calling private methods. The stated reason is that tests written that way keep passing when the wire behaviour breaks.

The client under test normally comes from a pytest fixture, a reusable object that pytest hands to a test. The file `tests/conftest.py` defines two shared ones, `client` and `async_client`. They point at `TEST_API_BASE_URL` and accept a strict-validation parameter. A test constructs a client of its own in one situation only, which is when it needs specific client arguments.

For the rest of a test's setup, CLAUDE.md directs contributors to pytest's own tools and names three. `monkeypatch.setenv` sets an environment variable for a test, `pytest.mark.parametrize` runs one test over several inputs, and `pytest.mark.skipif` skips a test when a condition holds.